**`--capacity 1` and `--drain-grace-sec 0` for Claude Tag self-hosted environments**

These two runner settings are part of giving each session its own container when Claude Tag (Claude in Slack) uses a self-hosted environment:

```
--capacity 1
--drain-grace-sec 0
```

The value `0` is the default for `--drain-grace-sec`. Along with these flags, run each runner process in a fresh container or VM that is destroyed when the process exits, and don't reuse a filesystem between runner restarts.